Prefix check failures for kept thinking have four history-shortening causes on Claude models with preserved thinking, such as Claude Fable 5.1. The check compares returned thinking blocks with the conversation that produced them, and it fails for thinking in:

* turns kept after a summary that your code wrote
* turns Claude produced while your code summarized in the background
* turns kept by pausing after compaction at a token threshold
* turns that come after a cut

For any of them, remove the `thinking` and `redacted_thinking` blocks or send `prefix_mismatch_behavior: "drop_block"` (beta) on each request that includes those turns.